Every session started from a Managed Agents deployment (beta, Claude API) needs to be told what to do. The instruction is written as a text block, wrapped in the `content` array of an event whose type is `user.message`:

```json
{"type": "user.message", "content": [{"type": "text", "text": "Compile yesterday's orders into report.md."}]}
```

That event is placed in the body of the Create Deployment call, `POST /v1/deployments`, inside the array named `initial_events`.